An architect at a real estate listings company is drafting the rollout checklist for a Claude workspace that will send safety data to the company's own Amazon S3 bucket. The bucket already has a KMS key, and a teammate asks whether the workspace needs its own encryption key before launch.

For customer-owned storage in Enterprise Frontier Safeguards (EFS, in beta), which keeps Sealed Safety Data in a bucket in your cloud account, these are two separate items. One is the bucket's own KMS key, created along with the bucket. The other is a customer-managed key for the workspace. Anthropic strongly recommends that second key for any workspace using customer-owned storage but doesn't require it.

On the checklist, the workspace key is therefore a decision, not a blocker. Before deciding, the team should review what a customer-managed key adds beyond the bucket's KMS key.